**Q: I'm new to this. I installed Claude Code with npm 12, and when I type `claude` it prints an error and exits with 126. What does that mean?**

That exit status matches the case where npm skipped Claude Code's install script. Claude Code 2.1.346 (December 11, 2026) improved npm 12 installs for exactly this situation in two ways: the error message gives the command that fixes the problem, and `claude` exits with status 126. Read the error text on your screen, copy the command it offers and run it. If you automate installs with npm 12, a script can look for exit status 126 from `claude` to catch a skipped install script.